**Matcher for `UserPromptExpansion` hooks (Claude Code)**

The matcher of a `UserPromptExpansion` hook in Claude Code is compared against `command_name`, the name of the command being expanded. This event runs when a user-typed command expands into a prompt, before it reaches Claude. A matcher of `deploy`, for example, targets `/deploy`. When the matcher is left empty, the hook fires on every prompt-type command.